To change a Zoom Phone recording's auto delete field or its status, an app uses one update scope for both endpoints ("Update Auto Delete Field" and "Update Recording Status"). Removing the recording through "Delete a call recording" takes a separate delete scope. The Zoom plugin for Claude gives these OAuth strings in its granular scopes reference, three forms apiece:

```
phone:update:call_recording
phone:update:call_recording:admin
phone:update:call_recording:master
phone:delete:call_recording
phone:delete:call_recording:admin
phone:delete:call_recording:master
```